**Does the screenshot caveat apply to browser use too?**

*I've shipped computer use agents on the Claude API and learned to watch screenshots when tuning prompt caching. I figured that was specific to computer use. Can I ignore it for the browser use tool?*

Keep watching it. Browser use has the same caching consideration as computer use: the presence or absence of screenshots in the conversation affects the messages cache. If one request contains screenshots and the next contains no images at all, or the other way round, the messages cache is invalidated. The tools and system caches sit earlier in the prefix hierarchy (`tools` → `system` → `messages`), so that change doesn't reach them. What you learned about screenshot presence with computer use carries over.